**Does the scvi-tools skill in Anthropic's bio-research plugin give any help when a spatial analysis goes wrong?**

Yes. The skill's spatial deconvolution reference, `spatial_deconvolution.md` in the GitHub repository anthropics/knowledge-work-plugins, includes a troubleshooting table for spatial transcriptomics analysis. Deconvolution here means estimating the cell type proportions at each spot of spatial data with the help of a single-cell reference. The table covers five issues:

1. Few common genes
2. Poor deconvolution
3. All spots assigned the same cell type
4. NaN proportions
5. Slow training

Each row pairs the issue with a cause and a solution. Slow training, for example, is traced to a large spatial dataset and handled by reducing `max_epochs` and increasing `batch_size`.